On Kofi's locked-down work laptop, a few tests for a rebuilt dispatch service fail because a tool isn't installed, and one module's toolchain won't start at all. He hopes these can be waved through, since the code itself may be fine.

The `modernize-verify` command in Claude Code's code-modernization plugin does not wave them through. A failure caused by the machine, such as a missing tool or a sandbox limit, is still a failure. Claude explains the cause in the suite's `note`, so Kofi can see why it happened. When the toolchain will not run at all, Claude records the suite with nothing executed and a `note` giving the reason:

```
"executed": 0
```

A suite where nothing executed is NOT PROVEN, the lowest of the command's three verdicts (PROVEN, PARTLY PROVEN, NOT PROVEN). It is never treated as a pass.